A revoked App Attest app integration stays revoked. The integration is the Claude Console registration through which an iOS or macOS app obtains tokens for the Claude API, and after revocation devices can't request tokens from it. Restoring access takes two steps: create a new app integration, then update the app so that it uses the new integration's client ID (`clid_...`). In the app's Swift code, that ID is the value passed to `.appAttest(clientID:)`.